**Worked example: which messages start a new task-budget turn?**

On the Claude API, a task budget (beta, header `task-budgets-2026-03-13`) is an advisory token allowance covering one agentic turn, also called an agentic loop. A turn is all that Claude does in response to one user message carrying no tool results, and it can stretch over several requests. Follow a repository audit on `claude-opus-5-6`.

**Message A** is plain text that asks for the audit. It has no tool results, so a turn begins.

**Message B** follows a tool call. It returns the result and adds an instruction:

```json
{
  "role": "user",
  "content": [
    { "type": "tool_result", "tool_use_id": "toolu_01", "content": "<npm audit output>" },
    { "type": "text", "text": "Also check the Dockerfile." }
  ]
}
```

The `tool_result` block means that the client is resolving a tool call from the current turn, so that turn and its budget continue. The added `text` block does not change this.

**A server-side compaction** now summarizes context partway through the turn. The budget does not reset, and tokens that the turn consumed before the compaction still count.

**Message C** arrives after the model has ended its turn because the budget ran out:

```json
{ "role": "user", "content": "Continue." }
```

With no tool results present, this starts a second turn with a fresh budget. One condition applies today: the first turn's history still counts in the countdown while it remains in the context. If a compaction at the start of the new turn summarizes those older tokens, they are excluded, but today that exclusion applies only to the budget carried across a server-side compaction.